`name` identifies an Agent Skill (a packaged set of instructions and resources for Claude) in the YAML frontmatter at the top of its `SKILL.md` file, and the field is required. Four rules govern the value. Its length is capped at 64 characters. Only lowercase letters, numbers and hyphens are allowed. XML tags cannot appear in it. The reserved words `anthropic` and `claude` cannot appear in it either. The value `nda-review` meets all four:

```markdown
---
name: nda-review
description: Brief description of what this Skill does and when to use it
---
```